# Building a Small Operator Toolkit for Managed Agents Sessions in Python

An operator who looks after Claude Managed Agents sessions (beta) needs a few helpers that work from a session ID alone, such as `"sesn_011CZxAbc123Def456"`.

1. **Survey.** Calling `client.beta.sessions.list()` with empty parentheses lists sessions.
2. **Inspect.** `retrieve` returns the session object; its `status` and `usage` fields report state and consumption.
3. **Export.** Files the agent placed in `/mnt/session/outputs/` are found by passing the session ID as `scope_id` to `client.beta.files.list`, along with `betas=["managed-agents-2026-04-01"]`.
4. **Retire.** `archive` and `delete` each take the same `session_id` keyword.

```python
import os
import anthropic

client = anthropic.Anthropic()

def inspect(session_id):
    session = client.beta.sessions.retrieve(session_id=session_id)
    print(session.status, session.usage)

def export(session_id):
    out_dir = os.path.join("session_files", session_id)
    os.makedirs(out_dir, exist_ok=True)
    files = client.beta.files.list(
        scope_id=session_id,
        betas=["managed-agents-2026-04-01"],
    )
    for f in files.data:
        if not f.downloadable:
            continue
        out_path = os.path.join(out_dir, f.id)
        client.beta.files.download(f.id).write_to_file(out_path)
        print(f"Saved {f.filename} to {out_path}")

def archive(session_id):
    client.beta.sessions.archive(session_id=session_id)

def delete(session_id):
    client.beta.sessions.delete(session_id=session_id)
```

Two lines in `export` deserve attention. The `downloadable` test exists because the scoped list contains mounted inputs alongside the agent's outputs. The `out_path` line joins the per-session folder with `f.id`; `f.filename` is an untrusted value, so the helper prints it for the operator's benefit and never writes to it as a path.